**List Work Items credentials on AWS and Google Cloud**

The beta List Work Items endpoint, `GET /v1/environments/{environment_id}/work`, changes its authentication according to the platform. On the Claude API it takes the environment key as a bearer token and rejects a Claude API key. On Claude Platform on AWS, and on Claude Models on Google Cloud (Anthropic managed), you authenticate with that platform's credentials instead of the environment key.